**Record your run's start time, not the newest timestamp**

Using the highest timestamp seen as a cursor loses activity when polling Claude Enterprise remote sessions through the Claude Compliance API. Activity times can trail the real activity, during a long turn by 1 hour or more, and an earlier time for one session may be stored after a later time for another. Save when each run starts instead. After a run finishes, meaning it reached a `null` `next_page` and fetched transcripts (the first default-order listing qualifies), subtract about 2 hours from its start and send that as the next `updated_at.gte`.